`pushMessages()` and `setMessagesParams()` modify the state of the Claude SDK tool runner (beta), the helper that loops over tool calls. In TypeScript and PHP, using them to add a failed turn as the last message makes the runner execute that turn's tool calls. A failed turn is one that stopped with `schema_enforcement_failed`, which models later than Claude 5.5 can return when output doesn't match its schema. Leave that turn out.